Cross-posting in Claude Managed Agents (beta) multiagent sessions puts a subagent's request for the client onto the primary thread. It covers a tool call paused for approval, either under `always_ask` or under `auto` with no determination, and a call that needs a custom tool result. The cross-posted request carries `session_thread_id`, which identifies the thread it came from. As a result, the client only needs to watch the session stream.